**I understood that an agent's scripts carry on after a turn goes wrong. So why did all my calls suddenly get error results after a `session.error`?**

Claude Managed Agents (beta) with async tools treats failures in two ways. After most stops, such as a refusal or a `billing_error`, the scripts through which the agent calls its tools stay open. Some errors aren't stops, and at those the server ends the thread's scripts and closes their calls.

Examples are a turn ended by an Anthropic safety check, a thread that isn't allowed to run or to use its model, and, on a subagent's thread, content that the Messages API can't accept. The server closes a call by writing a result with `is_error` set to `true`, so such an error can explain the results you saw.